**How to rename a memory**

Renaming a memory in a Claude API memory store (beta) is done with an ordinary update. Send a POST to `/v1/memory_stores/{memory_store_id}/memories/{memory_id}`, the Update a Memory endpoint, with the new location in the body. The memory still has the same `id` afterward, so code that stored the ID can keep using it. The field that carries the new location is `path`, and a request without it leaves the memory where it was.

```json
{"path": "/archive/old-notes.md"}
```